`"omitted"` is the default value of `display`, a field in the Claude API `thinking` parameter, on Claude 4.7 and later models and on Claude Mythos Preview. Under this value a response's `thinking` content block arrives with its `thinking` field empty. The block must still be passed back to the API, empty or not. To receive a summary of the thinking on these models, override the default in the request:

```json
{"thinking": {"type": "adaptive", "display": "summarized"}}
```

The block's `thinking` field then holds the summary.